# Troubleshooting: Claude's Answer Doesn't Match What You Had in Mind

**Symptom:** You send Claude a short, conversational question, and the response is weaker than you expected or takes a form you did not intend.

**Likely cause:** The prompt leaves Claude to guess what you want. According to the Claude Academy course "Claude with Amazon Bedrock," Claude gives its best responses when it is addressed as a capable assistant who needs clear direction.

**What to check:** Read only the first line of your prompt and test it against the two principles of the "being clear and direct" technique, which are clarity and directness. The line should be in simple language, and it should leave no ambiguity about what Claude is to do.

**Fix:** Replace the question with an instruction that starts with a direct action verb and is specific about the task. The course shows two rewrites of this kind.

- **Research request.** The original reads, "I was reading about renewable energy and geothermal energy sounds neat. What countries use it?" The replacement reads, "Identify three countries that use geothermal energy. Include generation stats for each."
- **Planning request.** The original reads, "What should this person eat?" The replacement reads, "Generate a one-day meal plan for an athlete that meets their dietary restrictions."

In each pair, the question mark disappears and a verb ("Identify" or "Generate") moves to the front, followed by a description of the expected output.